The environment variable `AWS_BEARER_TOKEN_BEDROCK` stores a bearer token for Claude on Amazon Bedrock. The Anthropic SDK reads it when resolving credentials from the environment, and the token then authenticates requests in place of AWS credentials. Passing the token directly to the SDK client in code is the other supported route. Bearer tokens suit corporate environments in which teams need Bedrock access without managing AWS credentials, IAM roles or account-level permissions.